Mei has a crate on crates.io containing her Model Context Protocol (MCP) server and wants it listed under her own server name. She is unsure how to prove that the crate really belongs to her and wonders which file should carry the evidence.

The MCP Registry (currently in preview) verifies ownership of a Cargo package through the package README. It checks for a string of the form `mcp-name: $SERVER_NAME` in that README, which is rendered to HTML and served by crates.io's static CDN. The `$SERVER_NAME` part must match the server name in `server.json`, the file describing the server. If `server.json` contains `"name": "io.github.username/widget-mcp"`, the README carries:

```markdown
- MCP Registry name: `mcp-name: io.github.username/widget-mcp`
```

Mei has to write the token as visible text, because crates.io strips HTML comments when rendering and a commented-out token would never reach the validator.